**Q: I'm the SRE writing our capacity plan for Claude Opus 5.6. What are the facts on limits and tiers?**

Plan around three points:

1. **Rate limits are shared.** On the Claude API, Claude Opus 5.6 shares its rate limits with Claude Opus 5.5, and that includes any custom limits your organization has.
2. **The ramp limit is separate.** Claude Opus 5.6 has its own, so schedule heavy traffic to move over gradually instead of in one step.
3. **Priority Tier isn't supported.** This matters for workloads coming from Claude Opus 4.8, 4.7, 4.6, 4.5 or 4.1. If your organization has a Priority Tier commitment, plan capacity for Claude Opus 5.6 separately.